**Q: Personal access token for an MCP server. What goes in the `auth` object of a Managed Agents vault credential, and is there refresh config?**

Use the `static_bearer` type, meant for MCP servers that accept a fixed bearer token such as a personal access token or an API key. It has no refresh flow, so there is nothing to configure there. The `auth` object you pass to `client.beta.vaults.credentials.create` in the Python SDK has three fields:

```python
auth={
    "type": "static_bearer",
    "mcp_server_url": "https://mcp.linear.app/mcp",
    "token": "lin_api_your_linear_key",
}
```

Swap in your server's URL and your token. The `token` value is write-only and never appears in responses. Vaults in Claude Managed Agents are beta (header `managed-agents-2026-04-01`).